**Questions and answers: checking uploaded files with Inference hooks**

**What do file checks add to Inference hooks?**
They give an organization's own endpoint a say over file uploads in claude.ai. Anthropic announced the feature in beta on December 4, 2026, and described it this way: "File checks, now in beta for Inference hooks, let your organization's endpoint deny covered file uploads in claude.ai before Claude stores them."

**Which uploads count as covered?**
Files uploaded in chats and files uploaded in classic projects, both in claude.ai, are the uploads that Anthropic says Inference hooks can now check.

**What can the endpoint look at?**
It can rely on a file's details, on the Microsoft sensitivity label that the file carries, or on the content of the file. Any of these can inform whether the endpoint allows the upload or denies it.

**At what point is the decision made?**
The allow-or-deny decision happens before Claude stores the file. Suppose a user uploads a document to a classic project in an organization that has enabled file checks. The endpoint could use that document's Microsoft sensitivity label to deny it ahead of storage, or it could allow it.

**Who enables the feature, and where?**
On Claude Enterprise, an Owner does it. The Owner opens Organization settings > Data and privacy > Inference hooks and turns on the option named "Check files", which is off by default.